Turning on 30-day retention is the wrong fix when a request through your zero data retention (ZDR) workspace, the one for eligible customers, fails on a model that your terms cover. A `404` or the model-specific data retention `400` is what the request returns until ZDR access is on. That behavior makes one such call the access test on the Claude API, Claude Platform on AWS, and Claude Models on Google Cloud (Anthropic managed). An error that continues goes to your Anthropic account team.